An unattended job at a vineyard turns harvest logs into summaries with Claude, running over a patchy rural connection. It tends to give up after three failed tries, and the developer would like it to persist a little longer without wrapping calls in a loop.

Those three tries are the Anthropic Java SDK's default: the first attempt plus up to two retries for retryable errors, such as connection errors, timeouts, 429 Too Many Requests and 5xx server errors. The count is set on the client builder with `maxRetries`.

```java
import com.anthropic.client.AnthropicClient;
import com.anthropic.client.okhttp.AnthropicOkHttpClient;

AnthropicClient client = AnthropicOkHttpClient.builder()
    .fromEnv()
    .maxRetries(4)
    .build();
```

The number counts retries, so `maxRetries(4)` allows up to five attempts in all. Between them the SDK waits for the time given in the `retry-after` response header, or applies a short exponential backoff.